**Q: I figured every hook in a Claude Code mod fires for all events of its type, so I'd have to check `e` by hand. Is there a built-in filter?**

There is, and it's called a matcher. In a mod, which is a Claude Code plugin with JavaScript or TypeScript event handlers called hooks, `on` accepts an object as its second argument, between the event name and the handler:

```javascript
on('command.run', { command: 'tally' }, async () => {
  return { text: 'Tally requested' }
})

on('ui.render', { component: 'Spinner' }, async ($, e, next) => {
  return next(e)
})
```

With `{ command: 'tally' }`, the first hook runs only when you type `/tally`. With `{ component: 'Spinner' }`, the second runs when Claude Code draws the spinner. A hook can also go without a matcher, as in `on('tool.call', handler)`. Use Claude Code v2.1.287 or later.